**When a user clicks "Send" in my app, Claude has to call `send_email` and nothing else. Should I strip the other tools from the request?**

You can keep them. The Claude Messages API lets you name the required tool in `tool_choice`:

```json
{"type": "tool", "name": "send_email"}
```

Claude must call `send_email`. Calling another tool, such as `get_order_info` or `create_invoice`, is not allowed, and neither is answering without a call.

This is forced tool use, so model support matters. Claude Fable 5.2 and 5.1, Claude Mythos 5.2 and 5.1, Claude Opus 5.6 and 5.5, and Claude Sonnet 5.6 and 5.5 reject the `tool` type with a 400 error. On those, stay with `auto` and request the tool in a `user` message. Other models, Claude Opus 5 among them, accept it, except with manual extended thinking, which returns an error.